**Q: If I retrieve a plugin through the Claude Plugins API, will I see who made it and when, or only its name?**

You see more than the name. An example 200 response from `GET /v1/organizations/plugins/{plugin_id}` includes these identifying fields (excerpt):

```json
{
  "id": "plugin_01JyHfbRkZvD1gW7oTqXc3Ne",
  "type": "plugin",
  "name": "code-review-helper",
  "display_name": "Code Review Helper",
  "description": "Reviews pull requests against your team's conventions.",
  "manifest_version": "1.2.0",
  "marketplace_id": "marketplace_01HxQ3v9KpZ2mTn8RwLc4Ys7",
  "owner": {"type": "organization"},
  "created_by": {
    "email_address": "user@example.com",
    "type": "user_actor",
    "user_id": "user_01WxYzAbCdEfGhJkMnPqRsTu"
  },
  "created_at": "2026-03-14T09:26:53.589793Z",
  "updated_at": "2026-03-14T09:26:53.589793Z"
}
```

The creator appears under `created_by`, the timestamps are `created_at` and `updated_at`, and the marketplace ID carries a `marketplace_` prefix. Only Claude Enterprise organizations without HIPAA readiness enabled can call this endpoint.